`client.Organization.SpendLimits.IncreaseRequests` in the Anthropic Go SDK has two methods for reading spend limit increase requests. `List` takes `anthropic.OrganizationSpendLimitIncreaseRequestListParams`, calls GET `/v1/organizations/spend_limit_increase_requests`, and returns a `*pagination.PageCursor[anthropic.SpendLimitIncreaseRequest]`. `Get` takes only the context and the request's ID string, with no params struct. It calls GET `/v1/organizations/spend_limit_increase_requests/{spend_limit_increase_request_id}` and returns a single `*anthropic.SpendLimitIncreaseRequest`.

```go
client.Organization.SpendLimits.IncreaseRequests.List(ctx context.Context, query anthropic.OrganizationSpendLimitIncreaseRequestListParams) (*pagination.PageCursor[anthropic.SpendLimitIncreaseRequest], error)

client.Organization.SpendLimits.IncreaseRequests.Get(ctx context.Context, spendLimitIncreaseRequestID string) (*anthropic.SpendLimitIncreaseRequest, error)
```